**Calls are failing because our CA was revoked. Surely that outranks the token leak?** *Same incident on our Claude Enterprise MCP tunnel: a connect token got exposed as well.*

The tokens still come first. When a connect token leaked and your certificate authority (CA) was revoked, the Owner creates new connect tokens, the engineer deploys them to each cluster or host that used the leaked one, and the engineer replaces the revoked CA right after that. Expect calls to keep failing until the CA is replaced, because requests fail on any install that still uses a revoked CA. Never add a CA again if its key could be exposed. And if both a setup token and a connect token, or anything else, could be exposed, check whether the compromise response applies instead.